**CLIENT and SERVER spans for Sessions API requests**

CLIENT spans in a Claude Managed Agents OpenTelemetry trace come from the Anthropic SDK running in your application, one per request. Examples are `anthropic.sessions.events.stream`, `anthropic.sessions.events.list` and `anthropic.sessions.events.send`. Under each of them, the API emits a SERVER span that carries the identical name. The SDK is also the emitter of `anthropic.custom_tool_use`, the span for running your custom tool. Neither the CLIENT spans nor the custom tool span appears unless SDK tracing is set up.